Campers asking a booking assistant about fire rules wait while the Claude API reads the same long park handbook on every call. The developer turns on prompt caching with the handbook placed first, and wants to know cheaply whether it helped before paying for a full test run.

For prompt caching, a shorter prompt or a per-call setting, the cheapest route that can see the latency effect is a probe that times one request shape. Here that shape is the handbook plus a typical question, timed for the current and changed setups in the same run.

A good probe number is half the evidence. Timing says nothing about quality, so the change still has to meet the eval, the project's test of answer quality, before anyone calls it a win. Until then its label is "quality not checked".